**When Claude Code reads `AGENTS.md`**

`AGENTS.md` is a repository instruction file that Claude Code can read in place of `CLAUDE.md`. By default it loads only if neither the working directory nor any directory above it contains a `CLAUDE.md`, `.claude/CLAUDE.md`, or `CLAUDE.local.md`. The personal file at `~/.claude/CLAUDE.md` is exempt from this check. When one of those three files is present, Claude reads it and leaves `AGENTS.md` unread, unless the **Project instructions** setting has the value `claude-md-and-agents-md`.